Marisol administers Claude Enterprise for an architecture firm. Staff have started building reusable workflows, and she wants to know which levers decide how far one person's creation travels. In Claude Enterprise these workflows are skills: folders of instructions, scripts, and resources that Claude loads when a task calls for it. Four separate distribution controls govern their spread, and together they form the organization's customization posture, meaning its rule for who may create, share, and scale customizations. Owner provisioning pushes a skill to every member. Skill sharing lets a member hand one to specific colleagues. Share with groups lets a member reach an entire group. Publishing governs submissions to the organization library. Because the four are separate, Marisol should review each of them, since changing one does not decide the others.